Getting a token for a different workspace without creating another profile takes two steps in `ant`, the command-line tool for the Claude API. Step one stores the new workspace ID in the config of the profile, which is the named sign-in record. Step two repeats the browser sign-in for that profile, since the stored ID alone does not rebind older credentials. For a profile called `other-ws`, the commands are `ant profile set workspace_id wrkspc_01... --profile other-ws` and then `ant auth login --profile other-ws`.